Speed gains and a larger bill can arrive together when an agent delegates. Handing off pieces that run well in parallel can shorten the job, but the subagents doing those pieces may make up a large portion of the session's cost. The setting to verify is the model that subagents run on by default. This check belongs in any design that follows the early testers who did well with Claude Fable 5.2 as planner and orchestrator for other models.